**Q: An unsupervised Claude Code run changed something important. How do I get an independent review of it?**

Get a cold second opinion. Open a fresh Claude Code session, or use a sub-agent, and have it review the changed code with no memory of how that code was built. This is the same sub-agent code review that you'd run before a pull request, pointed at the unsupervised run.

It's recommended for anything that matters. A reviewer with no stake in the approach catches things that the original run talked itself past. Use it alongside the other checks for an unwatched run: read the diff yourself, and turn the tests into a hook that gates the turn.